**Halting a response without ending the session**

Sometimes an agent in Claude Managed Agents (beta) must stop responding at once while its session stays available to continue when another message arrives. Expect three limits: a tool call in progress may finish, earlier actions and sent data are not reversed, and workflow runs carry on. An open workflow run can also hold the session in `running` when it would otherwise become `idle`. The event that produces this halt is `user.interrupt`.